A developer who rostered two workers might expect all delegation to go to those two. In Claude Managed Agents (beta), an agent of the `multiagent_20261001` type can also delegate to agents of its own definition unless it is configured otherwise. The cause is a pair of defaults that are both on for this type: `subagents` is enabled, and inside it so is `inline_agents`, the setting that permits self-defined delegates.